To label the todo that is currently being worked on, a Python Agent SDK progress tracker looks for the text in two places: when the task is first requested through `TaskCreate`, and again whenever `TaskUpdate` modifies it. The same lookup serves both calls and tolerates either a camelCase or a snake_case key in the tool input. Whichever spelling supplies the value, `activeForm` or `active_form`, the tracker saves it under `activeForm`.

```python
self.pending_creates[block.id] = {
    "subject": block.input.get("subject", ""),
    "activeForm": block.input.get("activeForm") or block.input.get("active_form"),
}
```

Here `pending_creates` is the tracker's dict of tasks still waiting for an ID.